**Review notes on the role for a nightly cleanup job**

The job removes old message batches, files, skills and Claude Managed Agents sessions on Claude Platform on AWS. Its author proposed this list of AWS IAM actions:

```text
aws-external-anthropic:DeleteBatchInference
aws-external-anthropic:DeleteFile
aws-external-anthropic:DeleteSkill
aws-external-anthropic:DeleteSession
aws-external-anthropic:GetFile
aws-external-anthropic:GetSkill
```

**Correct as written.** The four delete actions match `DELETE /v1/messages/batches/{id}`, `DELETE /v1/files/{id}`, `DELETE /v1/skills/{id}` and `DELETE /v1/sessions/{id}`.

**Missing.** The job finds its candidates by listing collections, and each listing has its own action: `ListBatchInferences` for `GET /v1/messages/batches`, `ListFiles` for `GET /v1/files`, `ListSkills` for `GET /v1/skills`, and `ListSessions` for `GET /v1/sessions`. It also cancels some batches, so `POST /v1/messages/batches/{id}/cancel` needs `CancelBatchInference`. Sessions that it archives go through `POST /v1/sessions/{id}/archive`, which needs `ArchiveSession`, and inspecting one at `GET /v1/sessions/{id}` needs `GetSession`.

**Broader than they look.** `GetFile` was added for metadata at `GET /v1/files/{id}`, but it equally authorizes `GET /v1/files/{id}/content`, the download of the file's bytes. `GetSkill` reaches `GET /v1/skills/{id}`, the list at `GET /v1/skills/{id}/versions`, any single version, and that version's `/content`. Drop either action if the job does not call its routes.

**Rightly absent.** A cleanup role has no use for `CreateBatchInference` (`POST /v1/messages/batches`), `CreateFile` (`POST /v1/files`), `CreateSkill` (`POST /v1/skills`), `CreateSession` (`POST /v1/sessions`) or `UpdateSession` (`POST /v1/sessions/{id}`).

CloudTrail classifies every action named here as a Data event, meaning a data-plane operation.